To generate insights rapidly without bottlenecking its data science team, a hypothetical company passes each analysis request through three agents in order. Scoping comes first, sorting the request into a descriptive, diagnostic, predictive or prescriptive type and routing it. Data engineering follows, producing cleaned, analysis-ready datasets. The analysis agent either does the work or escalates complex cases to a human data scientist with a handoff package. Outputs reach stakeholders after automatic validation and approval or a senior data scientist's review. This scenario is how Anthropic's "Building Effective AI Agents" guide illustrates sequential workflows.